**Choosing messages for a failed approval**

How many failure messages does a hotel guest-messaging tool need for the screen that customers see after the Claude approval page? Its developer already has a generic OAuth library and wonders what it will miss.

With Claude Platform OAuth, which is in beta, the errors that `auth.claude.com` sends to the app's redirect URI are standard OAuth 2.0 errors from RFC 6749, with one exception. Three values of the `error` query parameter deserve their own message:

- `access_denied`: the person declined, or can't approve this request.
- `server_error`: `auth.claude.com` failed to process the request, so the screen should ask the person to try again.
- `user_profile_already_linked`: the only non-standard error. The customer's organization is linked to the app through a different user profile, or the profile is linked through a different organization.

The developer should add handling for that third value, since RFC 6749 doesn't define it.